The `http_client=` argument of the Anthropic Python SDK client rejects clients from the old `httpx` package in v1. Passing an `httpx.Client` or `httpx.AsyncClient` from that package raises a `TypeError` at construction time, so the mistake cannot fail silently. A custom client must instead come from `httpx2`, the API-compatible fork that v1 of the SDK is built on.